**Keeping sensitive accounts out of computer use experiments**

Sensitive accounts and sensitive data should never be made accessible when trying out Claude's ability to request clicks and keystrokes in Anthropic's demo. That warning is shown in the chat panel beside the Firefox browser, even though the demo is meant as a safe, contained place to experiment. The demo is the Claude Computer Use Demo, the interface of Anthropic's computer use reference implementation.